Dmitri maintains an open-source recipe app with a dozen volunteer contributors, many of whom use AI coding agents. He is tired of reminding each person to think about disabled users. What he wants is standing guidance in the project itself, so that the agents working there get accessibility directions without his reminders.

Deque's Axe Accessibility plugin, listed in the Claude marketplace, has a skill aimed at such requests: `mcp-generate-instructions`. Its description says it should be used when a user asks to "generate accessibility instructions", "add axe instructions to my repo" or "bake a11y into my coding agent". A repo is a code repository, and a11y abbreviates accessibility. Dmitri would phrase his request in one of these ways, for instance "add axe instructions to my repo". The skill is one of four in the plugin, alongside `mcp-audit`, `mcp-setup` and `mcp-usage`.